**Q: Now that MCP has executable conformance tests, I treat them as the real spec and the English text as commentary. Fair?**

It's the other way around. SEP-2484, the Model Context Protocol proposal created 2026-03-27, states that conformance tests are derived from the specification text and are subordinate to it. When a test and the MCP specification disagree, the specification is authoritative and the test is a bug. The tests give SDK maintainers an executable target, but they don't override the prose they came from. If you find a merged test that contradicts the spec, the route is to open an issue in the conformance repository that cites the specific spec text.